**I heard a trading firm makes AI models sit the same test as its interns. Who does that, and how is it run?**

That is Optiver, a global trading firm. Among other evals, it tests new models on the exam it gives trading interns, which has 88 questions covering market mechanics, derivatives pricing, and risk and hedging. As described in Anthropic's article "How to evaluate new models," Optiver gave each model the full exam five times at each effort level, from low to extra-high, without tools. Effort level is the setting that determines how much a model reasons, checks, and explores before it answers.